**Field order in a hand-built request body**

An engineer building a car repair assistant sends a thick workshop manual with every request and relies on prompt caching for that repeated material. His service assembles the JSON by hand for Claude Models on Google Cloud (Google managed), and he wants long answers from `claude-opus-5` to continue after a cutoff.

Resumable Messages, in beta under the header `resumption-2026-10-08`, covers that: a paused turn can return a resumption token for the next request. Combining it with prompt caching on this platform brings an ordering rule. In every request body, `messages` goes before `resumption` and before any other top-level field that changes during the turn.

If he raises `max_tokens` or adjusts `server_timeout_minutes` between requests of one turn, those fields belong after `messages` as well. Developers on the Python, Go, Java, or PHP SDK follow a different rule: they hold `max_tokens` constant for the turn.